**How to prepare data foundations for analytics agents, following Anthropic's approach**

These steps follow "How Anthropic enables self-service data analytics with Claude," which Anthropic published on June 3, 2026.

1. **Begin with the foundations.** Anthropic calls strong data foundations the most important aspect of ensuring that analytics agents are accurate. The term covers the data models, transforms, tests and tables in a data warehouse, together with the metadata that describes them.

2. **Keep standard engineering practice.** Dimensional modeling, shift-left testing, and freshness and completeness checks on critical pipelines all still apply.

3. **Design for a different end user.** The data model is now consumed by agents acting for people with varying data expertise, where it once served experts such as data scientists. Results therefore can't rely on users validating the underlying correctness, since those users don't know how.

4. **Reduce each concept to one governed dataset.** Ambiguity is the primary target of this layer. In the article's example, revenue that resolves to one governed dataset rather than forty plausible candidates removes most of the problem before any search starts.

5. **Enforce currency where the models are defined.** Data sources, business definitions and schemas change constantly, and stale assets or agent knowledge start giving subtly wrong answers, a failure the authors call data staleness. The first defense sits in the repo that defines the canonical models, the natural place to enforce that they stay current.

6. **Pair the foundations with the other layers.** In Anthropic's agentic data stack, sources of truth work with data foundations against entity ambiguity, maintenance and validation processes counter staleness, and skills address retrieval failure by making sure the agent reliably finds and correctly uses the governed answer.